**invoice-chase: how Airwallex reminders are delivered**

The invoice-chase skill in Anthropic's small-business plugin states that Airwallex has no send-reminder or notify tool on an invoice. Every Airwallex-sourced reminder therefore goes out through the owner's mail connector, or comes back as copy, with the invoice's `hosted_url` as the pay link. That field exists only when `collection_method` is `CHARGE_ON_CHECKOUT`. An `OUT_OF_BAND` invoice may have only `pdf_url`, in which case Claude is told to link that and tell the owner the customer will pay by bank transfer.